The Windows path of the download script in claude-agent-sdk-python sits behind `platform.system() == "Windows"`, which makes it unreachable on Linux. The repository's verify skill drives it with a small runner that patches the platform check:

```python
patch.object(m.platform, "system", return_value="Windows")
```

The runner is paired with a stub `powershell` that reads the `-Command` text and honours `$env:CLAUDE_CLI_INSTALL_SCRIPT`. The skill calls this "the one place where forcing the platform is legitimate."